Which randomness values are safe to send? A developer at a hiking-gear retailer asked that while porting a product-description writer to Claude Fable 5.2 (`claude-fable-5-2`). The plan was to try number after number for each dial, note which ones the API accepted, and hard-code the survivors.

The dials are the sampling parameters `temperature`, `top_p` and `top_k`, and the experiment is unnecessary. Anthropic's guidance for Claude Fable 5.2 is to omit all three from the request. Some values of these parameters return a 400 error on this model, and a request that never includes them has no such value to reject.

The developer therefore deletes the three fields from the code that builds requests instead of tuning them. Anyone who needs to know exactly which values fail, perhaps to explain an old error log, can find them on the Sampling parameters page of the Claude Platform documentation.